**Q: What's the minimum I have to put in a per-tool entry for an MCP server on `anthropic_beta_bedrock_agent`?**

A: Only the tool's name. In the Anthropic Terraform provider, `anthropic_beta_bedrock_agent` defines a Managed Agents agent on Amazon Bedrock, and `tools.mcp_toolset.configs` is its list of per-tool overrides for one MCP server. Each entry in that list requires `name`, a string of 1-128 characters that identifies the MCP tool being configured. The entry's other attributes, `enabled` and `permission_policy`, are optional.

```terraform
tools = [{
  mcp_toolset = {
    mcp_server_name = "example_server"
    configs         = [{ name = "example_tool", enabled = false }]
  }
}]
```

The tool's `name` is separate from `mcp_server_name`, which identifies the server, allows 1-255 characters and must match a server name from the `mcp_servers` array.